`run_presentation` in `commerce_common/presentation.py`, together with each role's `enrichment.py`, handles UI components in the anthropics/commerce-agents reference agents. A component is validated, and its products, orders, metrics or changes are joined from the session's provenance records, which list the ids the session has seen. Any id that lacks provenance is dropped and reported. The `commerce-trust-safety` skill points to `commerce-ui-tools` for this area.